`Anthropic()`, the client constructor in the Claude Python SDK, takes its Developer API key (a secret created in the Claude Console) from the `ANTHROPIC_API_KEY` environment variable when it is called with no arguments. The other Claude SDKs and the Claude CLI look in the same variable. The constructor also accepts the key directly through `api_key`, which suits a key that your program has loaded from a secrets manager.

```python
client = Anthropic()  # reads ANTHROPIC_API_KEY
# Or pass a key that you load from a secrets manager:
# client = Anthropic(api_key=key_from_your_secrets_manager)
```